**Exercises: web tool settings in Claude Managed Agents**

These problems use `agent_toolset_20260401`, the prebuilt toolset, in which `web_search` searches the web for information and `web_fetch` fetches content from a URL.

**1.** An agent receives the URL of one recipe page and must summarize it. Which web tools should be on?

*Answer.* Only `web_fetch`, because the job is to read a URL. Nothing has to be found, so `web_search` stays disabled. The site is known in advance, so it belongs in `allowed_domains`.

```json
{
  "type": "agent_toolset_20260401",
  "configs": [
    { "name": "web_fetch", "enabled": true },
    { "name": "web_search", "enabled": false }
  ]
}
```

**2.** Someone deletes the `configs` array above, leaving `{ "type": "agent_toolset_20260401" }`. How many tools are now enabled?

*Answer.* All eight, both web tools included. For this reason the advice is to list the two web tools explicitly and begin with them off.

**3.** The environment's `networking` is changed to `limited`. Is the site's entry in `allowed_domains` still sufficient?

*Answer.* No. Under `limited` networking the site must also appear in the environment's `allowed_hosts`. `limited` is the only `networking` choice that restricts `web_fetch` and `web_search`.

**4.** Must the prebuilt tools be enabled as one block, and which settings restrict the web tools?

*Answer.* They can be enabled all at once or configured individually with `enabled: true/false`. The two settings that restrict `web_search` and `web_fetch` are `allowed_domains` and `blocked_domains`.